On a real estate agency's site, a web designer has left an empty box on the page for video walkthroughs and wants the call to appear there, with some sign that it connected. The minimal example in the Zoom plugin's ui-toolkit/web skill covers both needs for the Zoom Video SDK UI Toolkit, a pre-built video UI library imported as `uitoolkit`:

```javascript
uitoolkit.joinSession(document.getElementById("container"), config);
uitoolkit.onSessionJoined(() => console.log("Joined"));
```

`joinSession` starts the video session and takes two arguments. The first is a container DOM element, found here by the id "container". The second is the config object, which in the example holds `videoSDKJWT`, `sessionName`, `userName` and `featuresOptions`. After that call, the example registers `onSessionJoined`, the listener for a session that was joined successfully. Its callback prints "Joined" to the console, which gives the designer the confirmation.